Three people work on a museum audio-tour generator: one writes the code that calls Claude, one only checks finished output, and one looks after the account as a whole. The founder has started a document that assigns individual permissions to each person by hand.

Claude Models on Google Cloud (Anthropic managed) already bundles its Google Cloud IAM permissions into three predefined roles, and each contains the one before it:

- `roles/claude.viewer` (Claude Viewer): every `get` and `list` permission on workspace resources.
- `roles/claude.user` (Claude User): all of Viewer, plus every other permission on workspace resources.
- `roles/claude.admin` (Claude Admin): all of User, plus the permissions checked on the Anthropic organization.

The checker gets Viewer, the coder gets User and the account owner gets Admin, each granted on the Google Cloud project. Since Admin includes User and User includes Viewer, one role per person is enough.